`assets/` is an optional directory in an Agent Skills skill folder that contains static resources. It covers three kinds of content: templates, such as document templates and configuration templates; images, such as diagrams and examples; and data files, such as lookup tables and schemas. Like `scripts/` and `references/`, it is a recommended convention, and a skill needs only `SKILL.md` at minimum.